Finding, inspecting and archiving subagent threads takes three SDK methods in Claude Managed Agents (beta), where a thread is one subagent's event stream within a multiagent session. Python and TypeScript name them `list`, `retrieve` and `archive` under `client.beta.sessions.threads`. Go names them `List`, `Get` and `Archive` under `client.Beta.Sessions.Threads`. In all three languages the last method corresponds to `POST /v1/sessions/{session_id}/threads/{thread_id}/archive`, the REST operation known as ArchiveThread.